After a quiet month, the security lead at a chess-coaching platform asks for a tighter net around Claude plugins. The current Plugins API job catches `remote` plugins and bad or errored scans.

Two optional tests extend it, alone or together:

1. `reach`, which summarizes how far a version reaches on members' machines and beyond, is anything other than `contained`. This adds `privileged`, `null` (unclassified) and any value added later.
2. `content_scan` or `content_scan.assessment` is `null`, meaning that no completed scan is reported. Where content scanning is off, this can flag every plugin.

Any test on `reach` reads the stored value, and for an older version that value can understate its real reach.

Both fields come from `GET /v1/organizations/plugins`, called with an Enterprise Admin API key. Access is limited to Claude Enterprise organizations, excluding Claude Console organizations and those with HIPAA readiness enabled.